**A code comment that claims too much**

Reviewing a pull request for a ski-trip planner, a developer finds a new agent in which Claude clicks through resort websites to collect lift-pass prices. Above the request sits a colleague's comment: "API accepted this, so it counts as HIPAA-covered." The reviewer wants to know whether the comment is true.

The comment is false. The agent relies on the browser use tool, the client toolset declared as `browser_toolset_20260801` in the `tools` array of a Messages API request. Its HIPAA status is Not eligible, and it is not covered under HIPAA readiness. Requests that include the tool are nevertheless not blocked, so they can succeed normally. Acceptance of a request and coverage are separate matters, and a returned response shows only the first. The reviewer asks for the comment to read: "Browser use tool: not HIPAA eligible; requests aren't blocked."